**Q: I'm stubbing HTTP for tests. What verbs, paths and result types do the single-memory calls use in the Anthropic Go SDK?**

Three methods on the beta sub-service `client.Beta.MemoryStores.Memories` share the path /v1/memory_stores/{memory_store_id}/memories/{memory_id}, so your stub should route on the verb. `Get` sends GET, `Update` sends POST and `Delete` sends DELETE.

For results, `Get` and `Update` return `*anthropic.BetaManagedAgentsMemory`. `New` returns that type too, though it posts to /v1/memory_stores/{memory_store_id}/memories without a memory ID. `Delete` is the exception and returns `*anthropic.BetaManagedAgentsDeletedMemory`.

```go
var params anthropic.BetaMemoryStoreMemoryDeleteParams // fill in
deleted, err := client.Beta.MemoryStores.Memories.Delete(ctx, memoryID, params)
```